**Worked example: two lawyers, one setup skill**

Consider two hypothetical in-house lawyers, Priya and Tom, each running the cold-start-interview skill of ai-governance-legal, a plugin in Anthropic's claude-for-legal repository. The skill interviews a team and writes its AI governance practice profile.

Priya has never set up a claude-for-legal plugin, so `~/.claude/plugins/config/claude-for-legal/company-profile.md` does not exist on her machine. The skill asks her the company questions: practice setting, company name, industry, what the company sells, size, jurisdictions, regulators, risk appetite and escalation names. It writes her answers to the shared profile using `references/company-profile-template.md` and tells her: "I've saved your company profile — the other legal plugins will read it and skip these questions."

Tom already has that shared file. He sees one line restating his name, practice setting, company, industry and jurisdictions, and can say "update" to change it. He confirms, and none of the company questions are repeated. He still answers the plugin-specific ones, because playbook positions, review framework, house style and supervision model are kept per plugin.

Suppose Priya's company builds AI products for enterprise customers while Tom's deploys off-the-shelf AI tools internally. The interview is designed to establish which case applies before anything else, since the skill regards builder and deployer obligations as nearly opposite exercises and AI governance postures as varying enormously.

Both are then asked for seed documents. Priya gives a URL to her acceptable use policy, a prior impact assessment, key vendor AI agreements and a model inventory. Tom uploads his AI policy as a file, with an assessment and agreements, but has no inventory or allowlist/blocklist, which the skill requests only if they exist. Claude is instructed to read all that each provides.